**Can a small thinking budget stay on as a cost guard?**

*Our PHP service is moving to a Claude 4.7-or-later model. I'd like to keep `budgetTokens` in the request, purely so thinking can't run away with our spend. Any harm?*

The request will fail. On Claude 4.7 and later models, the Claude API answers with a 400 error when it receives `budget_tokens` (`budgetTokens` in PHP and Java, `BudgetTokens` in C# and Go). Remove the budget and switch to adaptive thinking, where Claude determines when and how much to think:

```text
thinking: {type: "adaptive"}
```

For the cost guard, use `maxTokens` in PHP (`max_tokens` in the API). It is a hard ceiling on a request's total output, thinking and response text combined, so set it high enough for both.